Three outcomes are possible when a Model Context Protocol (MCP) Specification Enhancement Proposal (SEP) is `in-review`: acceptance, rejection, or a return to `draft` with feedback. Writing `accepted` or `rejected` into the SEP header and onto the PR is the job of the sponsor, who represents the group backing the proposal. The decision itself belongs to the Core Maintainers.